**The Fast Mode documentation and what follows it**

The Claude API Fast Mode documentation answers three questions to settle before turning on the `speed` field: what fast mode speeds up, what its price multiplier applies to, and which features cannot be combined with it. Reading is only the first step. Fast mode is then measured on the developer's own workload, and its cost is counted against whatever cost limit the project has. Any report of the results also shows what the changes that add no cost, such as an output shape or lower effort, achieve without fast mode.